**We get a steady trickle of comments and reviews, and I'm tired of hopping between apps. A colleague told me the Windsor.ai social plugin for Claude can respond to people as well as publish posts. True?**

Your colleague is right. Windsor.ai for Social Media, a plugin for managing organic (unpaid) social media from Claude through Windsor.ai, covers responses on three platforms, according to its Claude marketplace listing. On Instagram it can reply to comments, hide them or delete them. On Threads it can answer replies. It can also reply to Google reviews. The listing mentions hiding and deleting for Instagram comments, while for Threads replies and Google reviews it mentions answering or replying.